A hotel signs up for a guest-review responder and is refused with `user_profile_already_linked`. The description begins `This organization already has an active connection`, yet the vendor's new record for the hotel has never been linked.

In linked billing (a Claude Platform beta), this means the selected Claude organization is connected through another of the app's user profiles. The vendor opens platform.claude.com/customers/user-profiles and looks for another profile of this hotel marked **Linked**. Anthropic doesn't show which organization a profile is linked to, so the hotel has to confirm that it's theirs.

If such a profile turns up, the vendor can bill through it, or unlink it and send the hotel to approve again with the refused profile. If none does, the person might have selected an organization belonging to another customer. They approve again and check their selection.